Priya maintains an app for a language tutoring company, and the app depends on ClaudeForFoundationModels, the package kept in Anthropic's anthropics/ClaudeForFoundationModels repository. Her product lead wants to try Sonnet 5.6 for practice conversations, but Priya's project is pinned to version 0.2.3 and she cannot find that model in it.

The fix is to move the dependency to version 0.2.4. That release of ClaudeForFoundationModels came out on 2026-12-21 and added three models together: Opus 5.6, Sonnet 5.6 and Fable 5.2. One upgrade therefore covers the model her lead asked for and also brings in Opus 5.6 and Fable 5.2, should the team want to compare them. Version 0.2.3, dated 2026-10-07, predates all three additions.